While reviewing the agents that help his newsroom, Karim notices that one custom tool shows no rule about when it may run. He wonders whether the blank means the tool is blocked or the data failed to load.

The reference for the Anthropic Terraform provider's `anthropic_beta_agents` data source settles it. The provider is in public beta and manages Claude Managed Agents resources as code. The read-only attribute `items.tools.custom.permission_policy` is described this way: "Permission policy for this tool. Can be absent when none was set, which means always_allow."

A missing policy on a custom tool is therefore an expected result. It shows that nobody set a policy, and it carries the meaning of `always_allow`. When the policy is present, its nested attributes are `always_allow`, `always_ask` and `auto`. In his review, Karim records the tool with the absent policy under `always_allow`.